**Claude Enterprise has a Compliance API and an Analytics API. Difference?**

They expose different kinds of data. The Compliance API gives programmatic access to activity logs, chats, files, and projects in Claude Enterprise. The Analytics API provides aggregated data on adoption and engagement. If you need the chats or files themselves, the Compliance API is the one to use, and if you want an aggregate picture of how widely Claude is being adopted, that comes from the Analytics API. Both belong to the plan's visibility and logging features, alongside audit logs and OpenTelemetry.